**We connect to Amazon Bedrock directly. Do we need to publish a model list somewhere for Claude for Outlook to show its model menu?**

You don't. On Bedrock direct, the Claude add-in works from a built-in model list, so Outlook displays the model menu at the bottom of the chat pane. The same holds for Vertex AI direct and for LLM gateways that use `gateway_api_format: bedrock` or `gateway_api_format: vertex`. When the selected model fails on any of these connection paths, the user can open the menu and pick a different model. Gateways in the `anthropic` format behave differently, since their menu depends on the response to `GET /v1/models`.